The m5-onboard skill in the cwc-makers plugin lists how an M5Stack device's serial port appears on each operating system. Boards connect either over native USB or through a USB-to-UART bridge chip such as the CH9102, and on macOS and Linux the two cases get different names:

- macOS: `/dev/cu.usbmodem1101` for native USB, `/dev/cu.usbserial-XXXX` for CH9102
- Linux: `/dev/ttyACM0` for native USB, `/dev/ttyUSB0` for a UART bridge
- Windows: `COM3`, `COM4` and so on, with Device Manager → Ports as the place to check if unsure